A software group has bought a small studio and wants to bring the studio's Claude organization under its parent organization. The studio uses just-in-time (JIT) provisioning, where a person's role comes from the mappings of the identity provider they last signed in through. Noor, a parent owner, finds that it can't join.

The group uses split domains: one of its domains signs in through two identity providers (SSO applications). That feature is in beta for parent organizations enrolled in centralized management, on Enterprise plans and Claude Platform.

While a domain has more than one identity provider, an organization can't join the parent with JIT on, and an organization already under the parent can't switch to JIT. SCIM directory sync and invite-only provisioning are the modes that work with split domains. To discuss split domains with JIT provisioning, Noor contacts the account team.